**Incident Walkthrough: A Hostname Move Silences Managed Agents Webhooks**

Consider a team whose paging tool listens for `vault_credential.refresh_failed`, the Claude Managed Agents webhook that Anthropic sends when an MCP OAuth vault credential fails to refresh. The team moves its service to a new hostname and leaves a `301` redirect on the old one, which is still the URL registered in the Console.

**What happens.** The next event is POSTed to the old URL and receives the `301`. Webhook delivery does not follow redirects, and a `3xx` response disables the endpoint at once. Its `disabled_reason` becomes `auto-disabled: endpoint URL returned a redirect (3xx)`.

**Why retries do not help.** An ordinary failed delivery gets up to three attempts per endpoint per event, spaced by jittered exponential backoff of 5 to 120 seconds. A response that triggers auto-disable is excluded from retries, so the first attempt here is also the only one.

**What recovery restores.** A redirect is one of three auto-disable triggers; the others are a URL that resolves to a non-public IP and sustained delivery failure. Each sets `disabled_reason`, and each can be reversed from the Console. Re-enabling does not bring back the gap, since events emitted while the endpoint was disabled are not replayed.

**Follow-up actions.**
- Register a URL that answers the POST directly.
- Check the credentials themselves for the period of the outage by listing or fetching them.
- Make that reconciliation routine. Even on an enabled endpoint, an event whose last attempt fails is dropped, with no queue and no signal that it was lost, so silence from the webhook does not prove that no refresh failed.